Multiplying by 1.3 is how an SQL-review tool's maintainer has been guessing prompt sizes for a move from Claude Sonnet 4.6 to Claude Fable 5.2. The roughly 30 percent increase of the tokenizer introduced with Claude Opus 4.7 varies with content, so query-heavy prompts deserve a real measurement.

The free Claude token counting endpoint supplies it. Send the identical request twice, once with the current model and once with the target model, then compare the two `input_tokens` values. This works because the endpoint counts under the tokenizer of the `model` passed. With the Python SDK:

```python
import anthropic

client = anthropic.Anthropic()

for model in ["claude-sonnet-4-6", "claude-fable-5-2"]:
    response = client.messages.count_tokens(
        model=model,
        system="You review SQL queries",
        messages=[{"role": "user", "content": "SELECT * FROM orders WHERE total > 100;"}],
    )
    print(model, response.json())
```

Both results are estimates and may differ slightly from actual usage.